**Adding chat, recording or captions to a Zoom Video SDK web session**

Chat, cloud recording and live captions each have their own client object in the Zoom Video SDK for Web, reached through a dedicated method. An app that wants live captions needs the LiveTranscriptionClient, obtained with `getLiveTranscriptionClient()`. Cloud recording is restricted to the host and goes through the RecordingClient from `getRecordingClient()`. For sending and receiving messages, the Zoom plugin's video-sdk/web skill points to the ChatClient, which comes from `getChatClient()`.